# Worked example: a month of plugin adoption per RBAC group

An administrator wants March 2026 plugin adoption for each role-based access control (RBAC) group. The Claude API's Get Plugin Usage endpoint answers this in date-range mode, where `starting_date` is inclusive and `ending_date` is exclusive. The API key must have the `read:analytics` scope; the `anthropic-version` header is optional but included below.

```bash
curl -g "https://api.anthropic.com/v1/organizations/analytics/plugins?starting_date=2026-03-01&ending_date=2026-04-01&group_by[]=rbac_group_id" \
    -H 'anthropic-version: 2026-10-21' \
    -H "Authorization: Bearer $ANTHROPIC_API_KEY"
```

Because the request groups by `rbac_group_id`, each row now includes that tagged identifier (`rbac_group_...`), spelled the way the spend-limits API spells it. Beside it, `rbac_group_name` supplies a display name when one can be resolved. A group that has been deleted shows a null name, so the report joins on the identifier.

Suppose one group has three members. Ana installs a plugin on March 2 and invokes it on ten different days. Ben installs it on March 5 and never invokes it. Chen has no activity with it at all.

The row's `install_count` is 2, the distinct users who installed the plugin in the window. Its `distinct_user_count` is also 2, since Ben's install alone qualifies him. Adding up daily `distinct_user_count` values would have counted Ana once per active day. The endpoint avoids this by recomputing both fields as exact distinct counts over the window, never as sums of per-day values. Parsing code should still accept null for `install_count`.

A user is attributed to every group they held during each covered UTC day, so group rows can sum above organization totals.